**A teammate's design note says to "hold" the wait call. What does that mean in practice, and what ends it?**

With async tools on the Claude API, holding means that your application leaves Claude's `wait` call unanswered for a while. The hold ends at the first of three events: a running call has a result to send, the user sends a message, or the time limit passes. That limit is the smaller of Claude's `timeout_seconds` and your `max_wait_seconds`.

Check first whether anything is running. If no call is, answer immediately, because no result can arrive. Also skip the hold when the same response calls another tool, since holding would delay that tool's first result.